A Claude plugin is a bundle of two things: a set of skills and the connectors those skills read from. Each skill is a set of instructions for a specific task. The Small Business plugin is one such bundle, available on Pro, Max, Ultra, Team and Enterprise plans. After it is installed, Claude already knows the steps for a range of tasks, so a prompt asking for one of them only has to be a few words long.